Field technicians at an elevator maintenance company often talk to Claude aloud. The developer tracking their migration assumed that anyone with a nonzero plain chat figure had not switched yet, and the technicians stay stuck on his "not migrated" list.

That test is unreliable with the Claude Enterprise Analytics API. Chat and Cowork unified brings Cowork's features into claude.ai chat, and most of its activity is reported under `chat_cowork_unified`. Some activity from its users, such as voice mode, can still be reported under chat or Cowork. A user's activity can also be split between products on the day they start using Chat and Cowork unified, and again on the day it is turned off for them. How the activity splits is not guaranteed.

Looking for activity in `chat_cowork_unified_metrics` on the user activity record is a more direct signal. The tracker should not assume any particular split on transition days.